In Anthropic's legal-clinic plugin (claude-for-legal repository), the commands `/ramp`, `/client-intake`, `/draft`, `/client-letter` and `/status` all read from the configuration written by the cold-start interview, the supervising attorney's one-time setup. The cold-start-interview skill explains why this matters: a generic configuration gives students generic output, meaning a default supervision model, default filing conventions and generic client-letter tone. The first week of a semester then goes to correcting what the tool assumed. More specific answers leave a new student less to unlearn.